# Questions and Answers: Tracing Figures in an Initiating-Coverage Model

The README of Anthropic's anthropics/financial-services repository says its agents draft analyst work for review by a qualified professional. Several rules in Task 2, Financial Modeling, of the repository's initiating-coverage skill make Claude's Excel work traceable.

**Where does a reviewer learn which filing the history came from?**
For a public company, the historical workbook has a sheet named "Notes". It gives the 10-K filing date and the fiscal year end. The Step 1 verification checklist also requires data sources to be documented with 10-K dates and page numbers.

**Where are unusual items and accounting differences recorded?**
"Notes" covers those too: one-time items or adjustments, non-GAAP versus GAAP differences, the segment breakdown if revenue is split by product or geography, and notes on data quality and limitations.

**Can a formula contain a typed-in number?**
Only a constant can, such as 12 months. Otherwise the formatting standards bar hardcoded numbers from formulas.

**How is a large sheet kept readable?**
The standards call for clear section headers, professional borders and shading, and grouped rows that collapse. Key inputs and outputs have named ranges, and units such as $ thousands or $ millions are shown clearly.

**What must hold before the historical extraction counts as done?**
Besides documented sources, the checklist has four conditions. The three financial statements are extracted for 3-5 years, the numbers reconcile across them so that net income ties, the key metrics are calculated correctly, and the Excel file is saved and can be opened.